**Outcomes and prebuilt skills: hosted features missing from self-hosting**

Outcomes and prebuilt skills are two hosted Managed Agents features that a self-hosted Claude Managed Agents server doesn't offer. Outcomes have a grader check work against a rubric. On your server, a `user.define_outcome` event gets a `400` error, so the task description goes in a `user.message` event. The prebuilt skills used in the hosted Skills guide's examples are replaced by custom skills that you upload. Each custom skill keeps its files in one top-level folder, as in `my-skill/SKILL.md`.